`allow_package_managers` and `allow_mcp_servers` are boolean flags in the `networking` object of a Claude Managed Agents cloud environment. They are used together with `"type": "limited"` in that same object. The object is nested in the `config` dict that Python code passes to `client.beta.environments.create`. Here both flags are `True`:

```python
config={
    "type": "cloud",
    "networking": {"type": "limited", "allow_package_managers": True, "allow_mcp_servers": True},
}
```